**Do I have to describe each of my Python functions to Claude by hand before it can call them as tools?**

Not if you use the `beta_tool` decorator from the Anthropic Python SDK. As shown in the Claude Cookbook's November 24, 2025 compaction recipe, the decorator makes a function accessible to Claude as a tool. It extracts the function's arguments and its docstring and provides them to Claude as tool metadata.

```python
from anthropic import beta_tool

@beta_tool
def get_next_ticket() -> dict:
    """Retrieve the next unprocessed support ticket from the queue."""
    ...
```

In this example, the docstring about retrieving the next unprocessed ticket is what Claude receives as a description. Because the docstring is passed along, write it to say clearly what the function does.